**XML section headers in the Claude Cookbook sublease prompt**

XML section headers are how the Claude Cookbook summarization guide gives a sublease summary a shape that code can parse. The prompt in its Python function `guided_sublease_summary`, which defaults to `claude-sonnet-5-5`, asks for bullet points nested within an XML header for each part of the summary. A brief sample follows the instruction, so that Claude sees the intended layout:

```text
Provide the summary in bullet points nested within the XML header for each section. For example:
<parties involved>
- Sublessor: [Name]
// Add more details as needed
</parties involved>
```